**Comparing products before buying**

A more informed purchase decision is the benefit Anthropic described for people who are shopping. The approach it outlined in March 2025 is a comparison drawn from multiple sources and covering three things: a product's features, its price and its reviews. Anthropic included this shopper example in its list of popular ways to use Claude with web search, the feature that lets Claude consult the internet.